A Java team whose build already fixes the version of its JSON library may ask which releases the Anthropic Java SDK accepts. The compatible range begins at 2.13.4 and includes higher versions. The release that the SDK itself pulls in by default is newer, at 2.19.4. Both numbers refer to Jackson, the library with which the SDK serializes and deserializes JSON for the Claude API. Older Jackson releases have bugs that the SDK doesn't fully work around.